**Is the fixed thinking budget still used by Managed Agents on newer models?**

*We ran agents on Claude 4.5 for a while and got used to the preset reasoning budget. Does it carry over after moving the agent to a later model?*

It doesn't. The preset, unchangeable budget applies when Managed Agents runs a Claude 4.5 model, where the service enables manual (budget-based) thinking itself. Once the agent uses a model newer than Claude 4.5, Managed Agents uses adaptive thinking, the mode that works without a `budget_tokens` value.

In neither case do you supply a budget, since that setting exists only on the Messages API. For control over depth and cost with adaptive thinking, set effort on the agent's model.